**A model ID that stopped working in August 2026**

If an older script began failing on every Claude API call on August 5, 2026, its model string is worth checking. This ID has returned an error since then:

```
claude-opus-4-1-20250805
```

The recommended replacement was Claude Opus 5, while researchers needing the old model can ask for continued access via the External Researcher Access Program. The string belongs to Claude Opus 4.1, which Anthropic retired that day.